**I'm fairly new to Zoom OAuth. I assumed each PAC scope unlocks a different set of endpoints, with the master one getting the most. Is that how it works?**

No. Zoom's three classic PAC scopes all map to the same single API, "List a user's PAC accounts". The Zoom plugin for Claude, kept in the anthropics/knowledge-work-plugins repository, lists them in its classic OAuth scopes reference as `pac:master`, `pac:read` and `pac:read:admin`. Where they differ is in the description. `pac:read` is labeled "View your audio conference info", while `pac:read:admin` is labeled "View all users' audio conference info". The `pac:master` entry carries no description, only that one associated API.